Halfway through the month, a sales engineer named Tomasz wonders how close he is to his allowance and when it starts over. He also remembers leaving himself logged in on a borrowed laptop at a trade show. He has a usage-based seat on a Claude Enterprise plan.

Settings > Usage, in Claude on the web or Claude Desktop, handles both concerns. It shows his spend this month, any monthly spend limit set for him, and when it resets. It lists the devices signed in to his account, and he can sign out of other browsers and apps from there, including that laptop.

The page also shows his share of requests by product and by model this month. Those shares disappear if his organization has turned off Member analytics, the organization-wide setting that controls usage breakdowns.